`pluginSuggestionMarketplaces` is the Claude Code managed settings key that lists the marketplaces allowed to surface plugin suggestions. Marketplace owners attach `relevance` signals to entries so that Claude Code suggests a plugin when a project matches. Listing the name is one of three conditions: the marketplace must also be registered on the user's machine, and its source must be declared in the same policy, either as its `extraKnownMarketplaces` entry or as an allowlist entry. The official marketplace needs only the name.